A Claude API agent that splits work across simultaneous requests may finish sooner and cost more. Every one of those requests has a context of its own to read, and launching them at the same instant means no prompt cache is shared among them. Compare the combined spend of the main agent and all these requests against the user's cost limit before adopting concurrent subagents.